**I'm extending the Pitch Agent plugin and found XML snippets for arrows, text boxes and pictures in its pitch-deck skill. Am I supposed to paste those in to build slide elements?**

No. The PowerPoint XML Reference in the pitch-deck skill (Pitch Agent plugin, GitHub repository anthropics/financial-services) shows OOXML patterns for arrows, chevrons, text boxes, filled shapes, images and connector lines, but it intends them for reference and for targeted changes to elements that already exist. Wherever the python-pptx library has an API, such as for creating shapes, adding text boxes or inserting images, use python-pptx. Also treat example colors like `E67E22` and `D35400` as placeholders, and substitute the brand colors of your template.